Avoiding API version `2026-10-21` matters for Python and PHP code that calls Claude models numbered 4.6 or lower on Amazon Bedrock, since sending it to them can produce a 400 error. The upper bound differs by language. PHP stays under 1.0 and also needs the AWS SDK for PHP, while Python stays under 2 and includes the `bedrock` extra. The resulting Anthropic SDK installs are:

```bash
composer require "anthropic-ai/sdk:<1.0" aws/aws-sdk-php
```

```bash
pip install -U "anthropic[bedrock]<2"
```